**`claude_code_self_hosted_runner_sessions_started_total` for fixed-fleet throughput**

`claude_code_self_hosted_runner_sessions_started_total` increments each time a Claude Code self-hosted runner spawns a session's child process. On a fixed fleet whose runners outlive their sessions, with `--drain-grace-sec` above `0`, it yields throughput:

```text
sum(rate(claude_code_self_hosted_runner_sessions_started_total[5m]))
```

The query does not carry over to a one-shot fleet (`--capacity 1` with the default `--drain-grace-sec 0`). There the series has the same scrape-window problem as the end-of-session counters, so rely on the queued-sessions count instead. Claude Code self-hosted environments are in public beta on Team and Enterprise plans.